The selection step of a measured latency search on a Claude API workload asks one question twice: which eligible configuration (a model, effort level and thinking setting, with the changes it carries) is fastest on the chosen wait? It is asked first of configurations costing no more per task than the baseline, meaning the current setup, and then of every eligible configuration. The two answers are the search's results. When the user's cost limit per task is no higher than today's cost, both questions return the same configuration, and the report says so.